**Looping over `response.content` for text editor calls (Python)**

`response.content` is the list of blocks in a Claude Messages API response from the Python SDK. To process text editor tool calls, iterate over it and select blocks whose `type` is `"tool_use"`. Pass each to your own handler function (`handle_editor_tool` below, which runs the requested file command), then wrap the output in a `tool_result` for Claude.

```python
for content in response.content:
    if content.type == "tool_use":
        result = handle_editor_tool(content)

        tool_result = {
            "type": "tool_result",
            "tool_use_id": content.id,
            "content": result,
        }
```